**Wrong system prompt went out to thousands of queued Claude requests. Is there an abort button in the Python SDK, or do I have to let the whole batch finish?**

You can abort it. The Message Batches API, which processes groups of Messages requests asynchronously, has a cancel endpoint for any batch that is still processing. In the Python SDK, pass the batch ID to `client.messages.batches.cancel`, and the call returns the batch object:

```python
import anthropic

client = anthropic.Anthropic()

MESSAGE_BATCH_ID = "msgbatch_01HkcTjaV5uDC8jWR4ZsDV8d"

message_batch = client.messages.batches.cancel(MESSAGE_BATCH_ID)
print(message_batch)
```

The ID is in the response you received when you created the batch, and you can also find it by listing your batches. Cancellation isn't instant: the returned batch has a `processing_status` of `canceling` at first.